**Q: The MCP Python SDK already gives me a session object. Wrapping it in my own class feels like needless boilerplate. What does the wrapper buy me?**

The main reason for the wrapper is cleanup. The Client Session in the Model Context Protocol (MCP) Python SDK is the actual connection to the MCP server, and it requires proper resource cleanup once you are done with it. The Claude Academy course "Building with the Claude API" wraps the session in a custom MCP Client class so that this cleanup is handled automatically. The class also makes the session easier to use, since the rest of the application gets simple method calls such as `list_tools()` and `call_tool()` and can ignore the connection details.